Reviewing a pull request for a ski resort's lift-status chatbot, a senior engineer spots new monitoring packages. The bot has sent traces to the resort's dashboard through the OpenTelemetry SDK for a year, and the change was only meant to make its Claude calls appear there too.

Those additions can be dropped. Setting up OpenTelemetry tracing with the Anthropic SDK calls for installing the OpenTelemetry SDK only when the application doesn't use it yet. The chatbot needs the latest Anthropic SDK, which uses the tracer provider (the object that creates spans and passes them to an exporter) that the application registers.

An application starting from nothing is the other case. It installs the OpenTelemetry SDK with a console exporter, whose purpose is to print spans, the records of individual operations, so they can be seen before an observability platform is connected. In Python that is:

```bash
pip install opentelemetry-sdk
```